Marta runs a small online shop selling handmade ceramics, and she's tired of logging in to one website for postal labels, another for express parcels and a third for overseas orders. She asks her developer whether a single integration could reach all of those companies.

Shippo is built for that problem. It is multi-carrier shipping software, meaning one service that links a business to many carriers, the companies that physically move parcels. E-commerce businesses, marketplaces, and platforms use Shippo to connect to shipping carriers around the world from one API. The carriers include USPS, UPS, FedEx, DHL, and 40+ more. For Marta's developer, this means working with one API, Shippo's, to reach those carriers. Shippo also has a connector in the Claude marketplace that brings this shipping access to Claude.